**Tradeoff levers for Claude API latency**

Tradeoffs are the kind of Claude API latency lever that exchanges dollars, capability or answers for seconds. Five levers belong to it: fast mode, effort, model choice, turning thinking off, and limits on the longest task. Each one gives something up in return for a shorter wait. When neither the request nor the latency profile sets an order, tradeoffs are tested last, following request and display settings and then loop and output changes.